**Did Quantium really give Claude Enterprise to the whole company, or was it only the technical teams?**

It went to the whole company. In a Q&A with Anthropic, Justin Spratt, Executive, AI Partnerships at Quantium, said: "We've rolled Claude Enterprise out to all our 1,200 employees, with 91% weekly usage." Anthropic's customer page for the Australian AI and data analytics firm gives the count as 1,200+ Claude Enterprise users and describes the 91% weekly usage figure as applying across Quantium's global workforce. Spratt said this level of adoption was not an accident, and attributed it to leadership using the tools themselves and the rest of the organization following.